**Q: My assistant gets summarized partway through a long session, and I'm worried it'll retry things that already failed or forget that the user said "don't do that." How do I guard against this?**

Give the summary a dedicated place for mistakes. The session memory prompt in the Claude Cookbook recipe "Session memory compaction" has Claude write an Errors & Corrections heading covering three things: problems encountered and how they were resolved, approaches that failed (listed so they aren't retried), and user corrections. Corrections must be captured word for word because they represent learned preferences:

```
## Errors & Corrections
- Problems encountered and how they were resolved
- Approaches that failed (so they aren't retried)
- User corrections: "don't do X", "actually I meant Y", "that's wrong because..."
Capture corrections verbatim—these represent learned preferences.
```